**Claude Code Bash sandboxing on Windows**

Bash sandboxing on Windows depends on WSL2. To use this feature, which limits where Claude's shell commands can write and which websites and servers they can reach, run Claude Code in WSL2. Then install the packages that Linux needs, bubblewrap and socat. With Debian or Ubuntu in WSL2, the command is:

```bash
sudo apt-get install bubblewrap socat
```

Restart Claude Code after installing.